Lena supports a trading desk and wants each analyst's Claude Desktop to use the company gateway, reach one internal tool server, and tag telemetry with the person's email and team. A bootstrap server fits, because this HTTPS endpoint returns a separate JSON configuration for each user. In the flat format, managed-configuration key names sit at the top level:

```json
{
  "inferenceProvider": "gateway",
  "inferenceGatewayBaseUrl": "https://llm-gateway.example.corp",
  "inferenceCredentialKind": "interactive",
  "inferenceModels": ["claude-opus-5", "claude-sonnet-5"],
  "managedMcpServers": [{ "name": "internal-tools", "url": "https://mcp.example.corp/sse", "transport": "sse" }],
  "allowedEgressHosts": ["*.example.corp", "pypi.org"],
  "otlpResourceAttributes": { "user.email": "alice@example.corp", "team": "trading" },
  "expiresAt": 1778700000
}
```

Lena's handler fills `otlpResourceAttributes` for the caller it authenticated. The endpoint is fully trusted, since it can set inference credentials, the egress allowlist and MCP servers, so she should harden it like a secrets-issuing service.